Intercom and Fireflies each cover one category of MCP connection (a link to an outside tool) in Anthropic's product-management plugin. Intercom is the user feedback tool, included for support tickets, feature requests, and user conversations. Fireflies is the meeting transcription tool, included for meeting notes and discussion context. Both are listed among the included connections in the plugin's README in the knowledge-work-plugins repository.